**Q: Packet's done. What does tax-prep suggest next?**

"Cash forecast" is the natural next step, according to the tax-prep skill in Anthropic's small-business plugin, because `cash-flow-snapshot` shows whether the estimated payment clears on its due date. Two nearby options are also named. "Close the month" (`/close-month`) keeps the next quarter's estimate on reconciled numbers, and "build me a report" (`report-builder`) tracks the tax set-aside over time. These offers come in one short close stating that the packet is ready for the accountant and built on closed books. Claude is told to offer at most three follow-ups and to skip any offer the owner already declined in the session.